**What progress updates are and what they require**

Progress updates belong to Claude's thinking feature on the Claude API. Whether they are written at all depends on the Claude model in use, so availability has to be confirmed for the specific model. They take the form of blocks within the response, and those blocks can be streamed. An application that consumes progress updates also needs handling for responses that stop early.